**Q: I created a local scheduled task in Claude Code Desktop, but the auto-written description is off and I'd like a custom schedule. Do I have to delete it and start over?**

No, you can edit it. On the task's detail page, click the pencil icon to open the **Edit** form. There you can:

- change the **Description** that Desktop filled in from your instructions
- select **Worktree**, which gives each run its own isolated Git worktree and is available when the task's folder is a Git repository
- switch the schedule to **Manual**, where the task runs only when you click **Run now**, or to **Custom**, where it follows a cron expression you enter